Existing Pact consumer tests may leave parts of an API unexercised, such as an operation, a status code, a required field in a request body or a required field in a response body. Finding which of these the tests do not exercise is the purpose of a coverage check in the Swagger Contract Testing plugin from the Claude marketplace. The skill that runs the check is pact-coverage.